**Testing or deleting a telemetry destination: permissions on AWS**

To run a test against a telemetry destination on Claude Platform on AWS, a client sends `POST /v1/organizations/telemetry_destinations/{id}/test`. To get rid of the destination, it sends `DELETE /v1/organizations/telemetry_destinations/{id}`. Neither permission responds to a workspace ARN, because both are account-scoped and are written with `Resource: "*"`. The test call is authorized by `TestAccountTelemetryDestination`, and the delete call by `DeleteAccountTelemetryDestination`.